**Memo: proposal to keep the contract-review eval in our repository**

To: tech lead, contract-review service

We used `/claude-api build-eval` to build an eval for our Claude-powered clause extractor, and it now has a baseline score. I propose that we commit it.

*Why.* The value of this eval lies in running it again. We will want the same measurement when the next model arrives, when next quarter's traffic comes in, and after each prompt rewrite. Committing is the recommended ending of the workflow for exactly that reason. Skipping the commit suits only a one-off eval that no one intends to rerun, and ours is not that.

*What goes in.* The recommended commit has four parts: the runner, the inputs, the grader, and `.claude/hillclimb/<flow>/` without its `traces/` subdirectory, where the transcripts live. A second option adds `traces/` to those same contents.

*How big it is.* I will measure before you decide. The method is to tally files and bytes under `.claude/hillclimb/<flow>/` once with `traces/` and once without, then add the runner and input files from wherever they sit in our tree. You will get a file count and a size in MB for each option.

*What comes next.* We built this eval ahead of a move to a newer model that we have not made yet, so the next command is `/claude-api migrate`. Had our goal been to hill-climb on the eval, meaning to push its score up from the baseline, the command would be `/claude-api hillclimb`.